**Q: In the Zoom plugin's Windows share capture example, I assumed that a 0 from `getSharingUserId()` always means nobody is presenting. Is that right?**

Not always. In this Zoom Meeting SDK example, from the partner-built Zoom plugin in Anthropic's knowledge-work-plugins repository, the helper returns 0 in three cases: the share controller pointer `g_shareController` is missing, the list from `GetViewableSharingUserList()` is null, or the list is empty because no one is sharing. In any other case it returns the first sharing user, read with `GetItem(0)`.

```cpp
unsigned int getSharingUserId() {
    if (!g_shareController) return 0;

    IList<unsigned int>* sharingUsers = g_shareController->GetViewableSharingUserList();

    if (!sharingUsers || sharingUsers->GetCount() == 0) {
        std::cout << "No one is sharing" << std::endl;
        return 0;
    }

    unsigned int userId = sharingUsers->GetItem(0);
    std::cout << "User " << userId << " is sharing" << std::endl;

    return userId;
}
```